**I switched off Allow local MCP servers in the Enterprise Admin Console, so I expected every local server in Claude Code to stop. Some are still running. Why?**

Those are likely servers on the `allowedMcpServers` list in the computer's managed settings. While **Allow local MCP servers** is off, the local servers on that list keep running for a signed-in developer. It makes no difference whether the computer sets `allowManagedMcpServersOnly`.

Two console settings end this behavior: having an `allowedMcpServers` list in your console JSON, or filling in **Allowed plugin MCP servers**. Setting your own list either way also stops the computer's allow rules for MCP tools, resources, and skills from applying.